**Q: How much writing room do students get on Word worksheets from the `k12-lesson-differentiation` skill, and when should I set the height myself?**

A: On the Word path, `workspace` blocks in `differentiation.json` render as open whitespace sized by grade automatically. Lower grades get much more room, K–5 prose answers get ruled lines, and math work space stays open for drawing. Set `height_pt` only when a task needs more than the default. The skill gives two ranges: 130–150 for full written explanations and exit tickets, and 90–110 for short extension questions. An exit ticket that needs extra room could be followed by this block:

```json
{"type": "workspace", "size": "large", "height_pt": 140}
```